**`client.beta.sessions.events.list` in Python**

`client.beta.sessions.events.list` reads the event log of a Claude Managed Agents session, which is a beta feature. With the Anthropic Python SDK you pass the session ID, a `limit`, and the beta identifier, then iterate over the returned events. The Claude Cookbook Outcomes guide published May 3, 2026 used the beta value shown here, with `session` being a session created earlier:

```python
import anthropic

BETAS = ["managed-agents-2026-04-01"]
client = anthropic.Anthropic()

for ev in client.beta.sessions.events.list(session.id, limit=1000, betas=BETAS):
    print(ev.type)
```